Two testers at a utility company each pulled the billing logic out of the same old codebase, compared their lists, and found that they did not match. One of them suspects a bug.

Both used Anthropic's Code Modernization plugin for Claude Code, where this outcome is expected. A model does the business-rule extraction, so two runs can find different rules. The plugin's README says to treat `BUSINESS_RULES.md` as reviewed output, not as a deterministic build artifact, and it suggests a business expert per domain as the reviewer.

Two things about the file help when reading either version. Rules are cut one per business decision, not one per branch of the code. Headings always take the same form:

```
### RULE-NNN: <name>
```

The testers can rely on that heading format in both files even where the rules themselves differ.